**Match the symptom to the limit in a Claude agent**

Start from what is going wrong with the slowest tasks of your Claude API agent. If someone is sitting in front of the screen, bound the time in seconds with a timeout and a clock the model can read. If the agent may loop through lookups without finishing, bound its model calls with a turn cap and a last-call message. If its replies go on too long, bound tokens using `max_tokens` and a task budget.